**Finding failed sessions on a Claude Code self-hosted runner: before spawn or after**

Which metric records a failed session depends on whether the session's child process had already spawned. If a checkout hook fails, git preparation goes wrong or there is a token issue, no child exists yet, and `session_init_errors_total` is the only place the failure appears. Once the child is running, a crash or setup failure that makes it exit by itself with a non-zero code is recorded in `claude_code_self_hosted_runner_sessions_failed_total`. Both are Prometheus series for Claude Code self-hosted environments, which Team and Enterprise plans can use in public beta.